**Got a block of gibberish where Claude's reasoning should be**

*So I was poking through my Claude API logs and one extended thinking response had an item with `type='redacted_thinking'` and a long scrambled string. Did the response get corrupted somehow?*

Nothing was corrupted. Every so often, Claude's internal reasoning is flagged by safety systems. When that happens, some or all of the thinking block is encrypted and returned to you as a `redacted_thinking` block instead of readable text. The scrambled string is that encrypted content, found in the block's `data` field.

Code that reads extended thinking responses should allow for this block type. With the Python SDK you can pick such blocks out like this:

```python
redacted_blocks = [block for block in response.content if block.type == "redacted_thinking"]
```